Two addresses matter when working with Zoom's group and user endpoints under `/scim2`. The canonical OpenAPI JSON that defines them is at https://developers.zoom.us/api-hub/scim2/methods/endpoints.json, and the base URL for their paths is `https://api.zoom.us`. Both addresses are given for the Zoom SCIM2 API in `scim2.md`, the reference file that the Zoom Plugin for Claude keeps in Anthropic's knowledge-work-plugins GitHub repository.